Raúl's report looks perfect: every computer in his company's OpenTelemetry collector loaded the hook, a pre-edit command that he delivers to Claude Code 2.1.336 or later from the Enterprise Admin Console. He is ready to declare the rollout complete.

The collector shows only sessions that send telemetry. A session that sends nothing, such as one from a signed-out developer, doesn't appear. A signed-out developer's sessions also run without the console's hooks, even on a computer that is on Raúl's list.

So Raúl compares the computers in the collector with the organization's own list of computers and follows up on any that are missing. To close the sign-out gap, he requires the sign-in with managed settings. Claude Code then refuses a session on a cloud provider or a gateway for a developer who isn't signed in.